Asana's ready-to-go AI Teammates are a set of 30+ prebuilt AI agents for marketing, ops, and IT. A team using Asana, the agentic work management platform, can start with these prebuilt agents. Asana's Claude Marketplace listing says that they learn from the team's feedback, "so every workflow starts smarter than the last."